**Q: Can an agent make a new Resend API key and set up event notifications through the Claude connector?**

Both jobs are covered by the Resend connector in the Claude marketplace. For Resend API keys, the connector offers three operations: create, list and remove. New keys are made with the tool `create-api-key`. Event notifications are handled through webhooks, which have a longer set of operations: the connector can create, list, get, update and remove them, and the tool for adding one is `create-webhook`. Get and update are thus named for webhooks, while the operations named for API keys stop at create, list and remove.